**Where does the Helm chart for a Claude Enterprise MCP tunnel keep the CA, and how do I get it into a file?**

Look in the `mcp-tunnel` Secret. The stored certificate authority (CA) is under the key `ca.crt`, and the server certificate is under `tls.crt`. This command decodes the CA into a local file:

```bash
kubectl -n mcp-tunnel get secret mcp-tunnel -o jsonpath='{.data.ca\.crt}' | base64 -d > ca.crt
```

Any `ca.crt` already in the current directory gets overwritten, so move an existing one or run the command elsewhere. You use the exported file with `openssl verify` when switching to a CA that setup added. If your install has another install name, use that name in place of `mcp-tunnel`.